**Q: Suppose the sweep goes looking for a sector-specific notice and can't find it. Does it just carry on with the website policy?**

Not silently. Claude is instructed by the policy-monitor skill, in the privacy-legal plugin of Anthropic's claude-for-legal repository, to say explicitly that it could not locate the sectoral notice, and not to default quietly to diffing only against the website policy. The skill gives its reason through an example: a fintech DPO (data protection officer) relying on a sweep that ignored GLBA would ship with an outdated regulator-facing notice and receive no warning. Its closing instruction on this point is "Surface the gap loudly."